An app's age explains why two similar billing scopes exist in Claude Platform Linked billing (beta), the feature that lets customers cover a product's Claude usage from their own Claude organization. If your OAuth app was registered in the Claude Console at a time when `billing:attribution` wasn't yet available, it may carry an older scope that has since been deprecated. That older scope is `org:billing_attribution`, and special rules govern the customers who approved nothing else.